**`overloaded_error` (503) and the billing check**

For apps on Claude Platform's linked billing beta, `overloaded_error` with status 503 reports that the Claude API couldn't confirm whether the customer can be billed. The request was neither served nor charged. Retry with backoff, and if a `retry-after` header is present, treat its value as the minimum wait. Requests that don't bill a customer can receive the same error when the Claude API is unable to read your organization's billing settings.